`\Anthropic\Messages\TextBlock` is the class of content block that holds reply text in the Anthropic PHP SDK. After `$client->messages->create()` returns `$message` from the Claude API, `array_find` searches `$message->content` for a block of that class. The null-safe operator `?->` then reads the `text` property and tolerates a `null` result from the search.

```php
$textBlock = array_find($message->content, static fn ($block): bool => $block instanceof \Anthropic\Messages\TextBlock);
echo $textBlock?->text;
```